The substantive response letter, Step 5b of the `dsar-response` skill in Anthropic's privacy-legal plugin, is the actual answer to a Data Subject Access Request (DSAR): the disclosure, the deletion confirmation or the portability export. It goes out by the statutory deadline, or by the organization's internal response SLA if that is tighter. The skill permits it only after identity verification is complete and both the Step 3 data location and the Step 4 exemption analysis are done.